A requested summary can fail to arrive from the Claude API in several ways, each with its own label. A truncated summary reports `max_tokens`. Lack of space for the summarization prompt reports `model_context_window_exceeded`. A call that ends with no text reports `end_turn`. The other two possibilities are `refusal` and `tool_use`. All five appear as the `stop_reason` of an on-demand compaction response (beta `compact-2026-09-04`) that contains no `compaction` block.